**When `stop_details` has a value**

`stop_details` sits next to `stop_reason` in a Claude Messages API response. On a `refusal`, where Claude declined to respond, this object identifies the policy category that triggered the stop. For every other stop reason it is `null`. Requests that enable Resumable Messages (beta) are the exception: each of their responses has `stop_details`, and the object's `type` repeats the value of `stop_reason`.